# Three ways an action can fail in the email-agent demo

The email-agent demo in the anthropics/claude-agent-sdk-demos repository offers *actions*: operations that a user triggers with one click in the chat interface. Under its Actions Specification (v2), each action comes from a *template*, a TypeScript file that exports a `config` (metadata plus a `parameterSchema`) and an async `handler` that does the work. The design anticipates three failures: an invalid template, missing or invalid parameters, and an error inside the handler. All three produce the same shape, a result object with `success: false` and a `message` that explains the problem.

**Unknown template.** When no template matches the requested ID, the message names that ID and lists the valid ones:

```typescript
if (!template) {
  return {
    success: false,
    message: `Template "${templateId}" not found. Available templates: ${availableIds.join(", ")}`
  };
}
```

**Bad parameters.** Parameters are checked against the template's schema before execution, and the validation errors are joined into one message:

```typescript
const validation = validateParams(params, template.config.parameterSchema);
if (!validation.valid) {
  return {
    success: false,
    message: `Invalid parameters: ${validation.errors.join(", ")}`
  };
}
```

**Handler exception.** The call to the handler sits in a try/catch block, which converts a thrown error into a failed result:

```typescript
try {
  result = await handler(params, context);
} catch (error) {
  return {
    success: false,
    message: `Action failed: ${error.message}`
  };
}
```

Each case has its own opening words (`Template "..." not found`, `Invalid parameters:` and `Action failed:`), so the message shows which check rejected the action.